When a US K-12 school or district wants all of its teachers in one shared Claude organization instead of separate individual sign-ups, the work falls to an authorized administrator, such as a district technology leader or a member of the school's IT staff. That person creates a free Claude Enterprise organization, which is how Claude for Teachers is rolled out school-wide or district-wide.